`actor_type` is a dimension of `GET /v1/organizations/analytics/usage`, the Claude API's beta endpoint for token usage. Sending `group_by[]=actor_type` fills `group.actor_type` on each row with the kind of identity that the usage is attributed to. The four values are `api_actor`, `federated_actor`, `service_account_actor` and `user_actor`. Whenever the row's `actor` object (the specific identity) is set, `group.actor_type` matches its `actor.type`. The field is populated only when `actor_type` is among the `group_by[]` dimensions.